**Q: Why does Claude render only the first part of my QuickDesign ad and then stop, when the rest could run in parallel?**

That pause is Rule 9 of the QuickDesign CLI skill in anthropics/claude-plugins-community: a multi-segment video plan halts after segment 1 until you have visually approved it, and segments 2..N wait. The reason is voice continuity. Audio extracted from segment 1 is passed to every later segment through `--reference-audio`, which keeps the same voice throughout. The skill warns that any defect in segment 1, whether the wrong voice, the wrong avatar identity, a mispronounced word or off-brand framing, is inherited by every segment that follows. Checking the first one catches the problem before it is copied.